**Q: Surely the Default Workspace stays untouched when our admin accepts the Platform Zero Data Retention terms? I thought ZDR only lands in a workspace we designate.**

A: That belief is wrong, and it matters. On Claude Platform, accepting those terms turns on zero data retention (ZDR) access to the models they cover in every workspace without 30-day retention, and the Default Workspace is included. Any unapproved end customers whose requests run there would get ZDR. Separate your traffic first, with unapproved customers in a 30-day retention workspace, and accept afterward. The only exception is when you use only a model for which Anthropic gave you a later date.